**Configuration error from overlapping upload and download directories**

With `/task/uploads` as an upload root, choosing `/task/uploads`, `/task/uploads/out` or `/task` for downloads produces a configuration error: the first is the root, the second sits within it, and the third encloses it. An overlap created by a symlink may go undetected, so ruling that out is left to you. The error comes from the file policy of the beta SDK browser toolset for Claude, `BetaLocalFilePolicy` in Python and `BetaNodeFilePolicy` in TypeScript, and the option to fix is `download_dir` or `downloadDir`.